**Does a custom authorization service need changes for the Files API?**

*Our self-hosted Claude Managed Agents deployment uses an authorization service that we run ourselves. We're about to enable the Files API so that clients can upload documents and attach them to sessions. Anything to add on the authorization side first?*

Yes. When a deployment uses its own authorization service, that service needs rules covering the Files API actions, whose names begin with `file:`. Two examples are `file:get` and `file:attach`, and the requirement covers the `file:` actions as a group, so don't stop at those two. Plan these rules together with the file store, the bucket or directory that you provide to switch on the Files API, which is in preview on self-hosted servers.